**Q: The IDs on my agent conversations are generated automatically. I'd prefer to pick the ID myself so it matches a record my app already created. Does the Claude Agent SDK for TypeScript allow that?**

It does, through the `sessionId` option. The Claude Agent SDK for TypeScript added it in version 0.2.33, and it specifies a custom UUID for the conversation in place of an auto-generated one. The value is a UUID, so generate one in your app, store it with your record, and supply it as `sessionId`. A free-form label such as a ticket name is not what the option was described as taking. You need version 0.2.33 or later.